A reviewer on a music-school scheduling app objects to a pull request: why let the Claude API assistant look tools up mid-chat when that adds a step? The assistant has 18 tools, and a typical request, such as moving a piano lesson, needs one or two.

The objection names the real cost. Tool search, which keeps definitions marked `defer_loading: true` out of the context window until Claude asks for them through a tool search tool, adds latency in the form of one extra turn to look up a tool. What it buys is a large drop in baseline context usage, the tokens occupied before any work starts. The trade fits when there are 10 or more tools and most go unused on a given turn, which describes this app. The author keeps the change.